**From text continuer to assistant**

A junior developer had heard that language models are trained to predict what comes next in a document. She could not square that with her daily experience, where she types a question and gets an answer instead of more text in the style of her question.

The missing piece is fine-tuning, as Claude Academy's course on AI capabilities and limitations explains. Pretraining yields a document completer with no concept of helping anyone. Fine-tuning is the later training stage that layers assistant behavior on top of that pretrained model. The course names three such behaviors: the model treats the user's input as a request, it answers rather than rambles, and it declines harmful asks. When her question gets a direct reply, or a harmful request is turned down, she is seeing the fine-tuned layer at work.